During rehearsal for a lunchtime talk, Diego told the demo agent to keep briefings under 200 words. Now each run opens with "Loaded memories from previous sessions:", and restarting the terminal changes nothing. He wants the audience to see the agent learn from a blank slate.

He is using the guided demo of Anthropic's Agent SDK workshop, a Python agent on the Claude Agent SDK. With `ENABLE_MEMORY = True`, it saves notes to `memory_store.json`, and they persist through terminal restarts. The reset command clears those saved memories:

```bash
./workshop reset
./workshop demo
```

On the next run the agent has forgotten his preference, because the `UserPromptSubmit` hook, which injects stored notes before each user message is sent, has nothing left to load. Deleting `memory_store.json` by hand also resets the memory. On stage, Diego can state a preference again and watch for the `save_memory` tool call.